`modernize-verify`, a command in the code-modernization plugin for Claude Code, gives every module exactly one verdict. The three possible verdicts are PROVEN, PARTLY PROVEN and NOT PROVEN. A script computes the verdict, working from files that the script parses itself. The plugin's 1.0.0 changelog describes this per-module verdict as part of the command's independent proof.